The preferred language for dictation in Claude for iOS or Android is selected on first use. When a person taps the microphone icon in the chat input field for the first time, they need to pick the language they want to dictate in. That first choice is not permanent, since it can be changed later in Settings. Languages other than English are supported in beta.